The heartbeat snapshot is the JSON message that the Claude desktop apps send to a connected device in the Hardware Buddy BLE Protocol to report the state of their sessions. It goes out whenever something changes, and a keepalive is also sent every 10 seconds. A device can use this rhythm to check the Bluetooth LE link: if no snapshot arrives for about 30 seconds, it should treat the connection as dead.